**Q: Monthly unique users per skill: add up the daily numbers?**

Don't add them, since a person who uses the skill on several days would be counted once per day. On the Claude API's Get Skill Usage endpoint (Claude Enterprise plan, key with the `read:analytics` scope), `distinct_user_count` is a number giving how many distinct users used the skill on the requested day. Ask for a date range instead, and the endpoint recomputes it as an exact distinct count over the whole window, never as a sum of per-day values:

```
GET /v1/organizations/analytics/skills?starting_date=2026-06-01&ending_date=2026-07-01
```

`starting_date` is inclusive and `ending_date` is exclusive, so this request covers all of June 2026. Only users whose usage involved an explicit activation of the skill are counted.